# Worked Example: Inspecting an MCP Server over SSH

A developer is logged in to a Linux machine over SSH and wants to try the published filesystem server for the Model Context Protocol. The session has no browser.

**Choosing the client.** The MCP Inspector's TUI client is an interactive terminal UI intended for cases where a browser is unavailable or unwanted. The `--tui` flag selects it, and its basic form is:

```bash
npx @modelcontextprotocol/inspector --tui node path/to/server/index.js
```

The machine's Node.js must be 22.23.4+, 24.22.1+ or 26.12.1+, and `npx` then runs the Inspector without an install.

**Supplying the server.** A published server is inspected by handing its launch command to the Inspector as arguments. The developer reads the server's README first, because each server needs different commands and arguments. In the default web mode, an npm server and a PyPI server are launched like this:

```bash
npx -y @modelcontextprotocol/inspector npx @modelcontextprotocol/server-filesystem ~/Desktop
npx @modelcontextprotocol/inspector uvx mcp-server-git --repository ~/code/mcp/servers.git
```

For the terminal, the developer puts the mode flag in front of the server command:

```bash
npx -y @modelcontextprotocol/inspector --tui npx @modelcontextprotocol/server-filesystem ~/Desktop
```

**Accounting for secrets.** The Inspector normally places OAuth tokens, OAuth client secrets and stdio `env:` values in the OS keychain. SSH and headless sessions count among the environments with no keychain, as do Termux, containers with a mounted volume, and Linux lacking libsecret or a Secret Service. If the developer later connects to a server that involves such secrets, they are saved to `~/.mcp-inspector/secrets.json`. That file is unencrypted unless a key is supplied, and the alternatives include getting a keychain back or holding secrets in memory only.